# Worked example: ticket-style commits with the TypeScript Agent SDK

**Goal.** An agent built on the Claude Agent SDK for TypeScript should write commit messages such as `PROJ-142: fix login redirect`, with no trailers.

**The conflict.** Stating the rule in your prompt is only half of the job. Claude Code still tells Claude to end each commit message with a `Co-Authored-By` trailer, so Claude holds two opposing instructions for one commit. When your agent supplies its own version of some guidance, turn off the built-in piece that it replaces.

**The code.**

```typescript
import { query } from "@anthropic-ai/claude-agent-sdk";

for await (const message of query({
  prompt: "Commit the staged changes for ticket PROJ-142",
  options: {
    systemPrompt: {
      type: "preset",
      preset: "claude_code",
      append: "Write commit messages as: <ticket id>: <summary>. Add no trailers."
    },
    settings: {
      includeGitInstructions: false,
      attribution: { commit: "", pr: "" }
    },
    allowedTools: ["Bash(git commit *)"]
  }
})) {
  if (message.type === "result") console.log(message.subtype);
}
```

**Reading the options.**

- `append` adds the commit rule after the `claude_code` preset, which is the Claude Code CLI's system prompt.
- `attribution.commit` controls the trailer and `attribution.pr` controls the pull request footer. Empty strings remove them, and text of your own replaces them.
- `includeGitInstructions: false` keeps Claude Code's own commit workflow instructions from competing with the appended rule.
- `allowedTools` lists only the commit command. Claude can inspect the staged work with `git diff --staged` without an entry, because that is a read-only command.

**Checking the result.** Stage some changes in a repository, run the script there, and then run `git log -1`. The new commit's message ends without a `Co-Authored-By` trailer.